**By hand or by code: two routes to Claude's Slack settings**

An organization owner can adjust the six Claude Tag settings without writing code, using Claude Tag settings in claude.ai (https://claude.ai/admin-settings/claude-tag). The programmatic route to those same settings has conditions: the organization must be a Claude Enterprise organization, and the feature is in beta under the header `experimental-claude-tag-2026-10-21`. That route is the Claude Tag API.